To feel responsive, a translation agency's project bot adds a new user message each time a lookup finishes: first the glossary, later the translator's calendar, each preceded by a short note.

That history breaks both rules that keep parallel tool use working in the Claude API. After a Claude turn with several `tool_use` blocks (tool requests), the next user message must carry exactly one `tool_result` per block, all in that same message, whether the calls ran concurrently or sequentially. Any text goes after every `tool_result` block.

```json
{
  "role": "user",
  "content": [
    {"type": "tool_result", "tool_use_id": "toolu_01", "content": "Glossary: 212 terms"},
    {"type": "tool_result", "tool_use_id": "toolu_02", "content": "Free from Thursday"},
    {"type": "text", "text": "The client prefers formal address."}
  ]
}
```

The bot should gather both results first and send them once.